When someone's content has been taken down and a service provider has passed along a §512(c)(3) notice under the DMCA, the recipient has to decide how to react. Anthropic's claude-for-legal repository handles that decision with a four-step triage: first a reading of the notice, then an assessment, then four options (comply, counter, engage, ignore) with a single recommendation backed by two sentences of rationale, and finally a written triage memo. The workflow is the respond mode of the ip-legal plugin's takedown skill, started with this command:

```
/ip-legal:takedown --respond
```